A webhook, in Claude Managed Agents, is a notification sent when a major event occurs, so that an application learns of the change without polling. The events cover state changes in sessions, which are long-running interactions, and in related resources such as vaults, agents, deployments and environments. Webhooks complement the SSE (server-sent events) event stream, which carries most real-time interaction with a session. The feature has beta status on both the Claude API and Claude Platform on AWS, and its beta header is `managed-agents-2026-04-01`.